**Design note: a supervisor for budget-capped sessions**

*Context.* A service runs a fleet of Claude Managed Agents sessions (beta header `managed-agents-2026-04-01`, Python SDK `anthropic>=0.121.0`). Each is created with a session budget, an enforced cap on list cost (token cost at public list prices). A session that reaches its cap goes idle with stop reason `budget_reached` and keeps its files, tool state and conversation.

*Detection.* The service does not stream these sessions. Keeping an event stream open per session only to notice a pause is unnecessary, so the supervisor subscribes to the `session.budget_reached` webhook in its place. The webhook fires a single time when a session hits its cap, and its payload names the session.

*Decision.* The supervisor takes the session named in the payload and chooses between two outcomes: raise the cap, or let the session stay paused. It can retrieve the session first to see what was spent.

```python
import anthropic

client = anthropic.Anthropic()
BETAS = ["managed-agents-2026-04-01"]

def grant_more(session_id):
    paused = client.beta.sessions.retrieve(session_id, betas=BETAS)
    print(paused.usage.list_cost, paused.budget.max_list_cost)
    client.beta.sessions.update(
        session_id,
        budget={"type": "limit", "max_list_cost": {"currency": "USD", "amount": "500"}},
        betas=BETAS,
    )
```

The amount is in cents, so `"500"` is $5.00. Once the cap exceeds the consumed cost, the session resumes the interrupted turn on its own, with no follow-up message.

*Constraints.* The supervisor may raise and lower `max_list_cost` any number of times, provided the new value is greater than the list cost already consumed; otherwise the update fails with a 400. This design never removes a cap. Removal is irreversible, and an uncapped session would leave the supervisor with no ceiling to adjust.